A security team at a freight marketplace wants alerts within minutes when someone changes a recorded statement about a security setting. Their developer has two worries: missing records that show up late, and alerting twice on the same record.

For Security posture activities in the Compliance API Activity Feed, a fixed look-back window handles the first worry. Every run sets `created_at.gte` to 4 hours before now and reads that entire span, which picks up activities that became queryable late. The job can run as often as the alerts demand, for example every 5 minutes.

Deduplication handles the second worry, and it is required. Consecutive runs overlap, so the same activity is returned many times. The job keeps the `id` of every activity it has stored and forwards an activity to the security information and event management (SIEM) system only when its `id` is new.